Elena tests her team's web shop against her own sandbox address and a favorite set of sample orders. She once added those details to the shared instruction file, and a colleague asked her to take them out.

Claude Code has a separate place for such notes: local instructions in `./CLAUDE.local.md`. This file holds personal, project-specific preferences, such as sandbox URLs or preferred test data. It applies only to her and only in the current project, unlike the team's `./CLAUDE.md`, which is shared through source control.

The file should be added to `.gitignore`:

```
CLAUDE.local.md
```

Elena moves her sandbox URL and test data notes into `./CLAUDE.local.md`. Local instructions are the most specific scope, so they load after managed policy, user and project instructions.